Jonas is an independent computational biologist with a 10x Cloud Analysis account and a new laptop. He wants Claude to launch and check his single cell runs, and he needs the exact clicks to connect the two. The connection is the 10x Genomics extension, which an individual user installs from inside the Claude Desktop App:

1. Download the Claude Desktop App.
2. In the app, go to Settings > Extensions.
3. Click "Browse extensions".
4. Click "10x Genomics".
5. Click "Install".
6. Follow the instructions to authenticate with the 10x Cloud Analysis account.

After the last step, Jonas can ask Claude in plain language to upload data, launch Cell Ranger pipelines and download results.